**Chatty question, sorry: I'd love to call my service account and its rule both `inference-worker` so they're easy to pair up. Will that collide?**

It won't. Names of Workload Identity Federation (WIF) resources on Claude Platform must be unique within an organization for each resource type, so a service account and a federation rule can share a name, while two rules cannot. The same holds for federation issuers. Each name also has to match `^[a-z0-9-]+$`, which permits lowercase letters, digits and hyphens and nothing else, and it must be 1 to 255 characters long. `inference-worker` passes. A name with a capital letter, a space, a dot or an underscore does not.